**Is `stdout` always there?**

*Ten years of subprocess habits tell me every execution result has a `stdout`. My logger for Claude API responses treats it as required inside `code_execution_tool_result` blocks. Safe bet?*

It isn't. A `code_execution_tool_result` block can contain an `encrypted_code_execution_result`, and that variant provides `encrypted_stdout` in place of `stdout`. A logger that requires `stdout` will find the field absent there, so check which kind of result the block holds before reading it.

You can meet these blocks when another tool in the request names code execution in its `allowed_callers`. The web search tool does this by default from `web_search_20260209` onward, including `web_search_20260318`.